**Q: When my main agent hands work to a subagent in the Claude Agent SDK, do they share one conversation? And what actually comes back?**

They don't share one. A subagent is a separate agent instance, and each one runs in its own conversation. This is called context isolation. That conversation starts fresh, with one exception: a subagent that is a fork does not start fresh.

The return path is the same in both cases. Whether or not the subagent is a fork, its intermediate tool calls and their results stay inside the subagent. The only thing the parent agent receives is the subagent's final message. So if a subagent calls Grep and Read many times on the way to an answer, the parent sees the answer and none of those individual calls or outputs.